The `bar-prep-questions` skill, published in the Law Student plugin of Anthropic's claude-for-legal repository, names nine community property states: CA, TX, AZ, NV, NM, WA, ID, LA and WI. It includes community property among the areas where bar-tested rules depend on the jurisdiction. The skill notes that the subject is tested on state-specific essays in California but is irrelevant on a pure Uniform Bar Exam (UBE), which tests no state-specific content.